# Troubleshooting: Agent SDK tool calls are denied although allow rules exist

**Symptom.** A Claude Agent SDK application has allow rules in `.claude/settings.json`, yet Claude's attempts to write files are refused.

**Background.** With Claude Code v2.1.302 or later, an app begins in the `default` permission mode unless it sets a mode itself or picks one up from `permissions.defaultMode` in its settings files. `default` has no mode-based auto-approvals. Claude Code denies every tool call that needs approval unless one of four things approves it: an allow rule, a hook, the `canUseTool` callback (the function your app provides for approval decisions), or a permission prompt tool. If your allow rule never matches and none of the other three approves the call, a denial is the expected result.

**Check 1: is the settings file loaded?** Claude Code reads allow, deny and ask rules from `.claude/settings.json` by default. Setting `setting_sources` in Python or `settingSources` in TypeScript changes that, and the rules then apply only if the value includes `"project"`:

```python
options = ClaudeAgentOptions(setting_sources=["project"])
```

Workspace trust also affects when allow rules in a project's `.claude/settings.json` apply.

**Check 2: is a path rule written against `Write` or `NotebookEdit`?** Such a rule is inert, because `Write(path)` and `NotebookEdit(path)` match no call. Rewrite it as `Edit(path)`, the form that governs all built-in file-writing tools. `Read` is the other tool whose scoped rules take a path pattern.

**Check 3: does anything handle the remainder?** In `default` mode, calls that need approval and match no allow rule go to `canUseTool`. Supply that callback if some calls should be decided at run time.